`claude-fable-5-2`, `claude-sonnet-5-6` and `claude-haiku-5-5` are the three Claude API model IDs that descriptive requests resolve to when a user names a trait instead of a model. Claude Fable 5.2 (`claude-fable-5-2`) covers the phrases "most capable model" and "most powerful". Claude Sonnet 5.6 (`claude-sonnet-5-6`) covers "balanced". Claude Haiku 5.5 (`claude-haiku-5-5`) covers both "fast" and "cheap". A request built from any of these words can be turned into an exact ID without a family name or version number.